**I parse Claude API stream events by hand. I've been looking for cache diagnostics at the end of the stream and can't find it. Is it split across events?**

Look at the opening of the stream instead. For a streamed response, the cache diagnostics result comes on the `message_start` event, and that event holds the full `diagnostics` field, so there is nothing to piece together. The field reports how this request compares with the one you named in `diagnostics.previous_message_id`. Its possible values match those of a non-streaming response: `null`, an object whose `cache_miss_reason` is `null` because the comparison was still running, or an object with a `cache_miss_reason` attached. Treat the middle case as inconclusive and check the following turn.